`client.Beta.Sessions.Events.NewToolRunner` is the Anthropic Go SDK helper that executes tools for a self-hosted managed-agents session. It accepts the same `anthropic.BetaTool` shape as the messages tool runner. For every call the session is waiting on, it runs the matching tool, posts the result and yields the dispatched call, so using it directly lets you observe each call. Close it with `defer`. It sends no heartbeats for the work item; the environment worker does that.

```go
runner := client.Beta.Sessions.Events.NewToolRunner(ctx, sessionID, anthropic.SessionToolRunnerOptions{
	// ...
})
defer runner.Close()
```